An in-house attorney at a retail chain worries that a review tuned for subscription software might skip the ordinary clauses she always negotiates, such as the liability cap and indemnity.

In Anthropic's claude-for-legal repository, the saas-msa-review skill of the commercial-legal plugin does both jobs. It tells Claude to read the team's config file first:

```
~/.claude/plugins/config/claude-for-legal/commercial-legal/CLAUDE.md
```

That file holds the playbook, the team's recorded contract positions. The general playbook for the company's side of the deal (liability, indemnity, termination, governing law) applies fully, so Claude is told to run all the standard checks from the vendor-agreement-review skill. The saas-msa-review skill then adds a SaaS-specific overlay on the terms that bite hardest in subscription deals. Her usual checks stay in place, with the subscription review added to them.